The Datadog entries in Claude Tag's connector list each correspond to one Datadog site and its API host. Datadog runs a separate API host per site, and a key only works against its own site. The entry selected when adding the connector therefore has to match the site of the Datadog account. An account on the EU site, for example, uses Datadog (EU), whose host is `api.datadoghq.eu`.